# Worked example: a code request in Claude Tag with nothing to clone

A backend team used the earlier Claude in Slack app (the Legacy version) for code work. Their channel now answers with Claude Tag (the New version). A developer mentions `@Claude` and asks for a fix in the team's repository, but Claude has no repository to clone.

**Why it happened.** Legacy answered as the requesting person, through that person's linked claude.ai account and connectors. Claude Tag instead acts as one agent identity for the team, using org-level service credentials that an Owner sets up once. That identity begins with no access of its own. GitHub repositories and other connections are not carried over from individual users' linked accounts.

**First step: connections.** An admin, who sets what Claude can reach in each channel, adds connections and configures GitHub access for code work.

**Second step: the team's skills.** The team keeps custom skills in the repository's `.claude/skills/` folder. Those skills apply only in threads that have the repository, which takes two actions:

1. The admin adds the repository to a bundle that applies to the channel.
2. The developer names the repository in the first message of the thread.

If the skills were meant for every channel in the workspace, or for all of Slack, the admin would add them through a skills repository instead.

**Third step: confirm the version.** A bundle takes effect only where the New version answers. Each workspace and channel has an enable switch and a **Claude Tag version** setting on its page, so the admin checks that the channel is enabled and answering as **New** before asking the developer to try again.